**Tool handler in the MCP TypeScript SDK**

A tool handler is the function passed as the last argument to `server.registerTool` in the MCP TypeScript SDK, and it runs when Claude calls the tool. It returns an object with a `content` array, and whatever that array holds is the tool result Claude reads. The JavaScript handler for `roll_dice` in Anthropic's MCP server quickstart rolls the dice and returns one text block:

```js
async ({ sides, count }) => {
  const rolls = Array.from({ length: count }, () => 1 + Math.floor(Math.random() * sides));
  const total = rolls.reduce((a, b) => a + b, 0);
  return { content: [{ type: 'text', text: `Rolled ${count}d${sides}: [${rolls.join(', ')}] total=${total}` }] };
}
```